**If I switch the guest setting to Full access, Claude can do everything in a guest channel, including searching our Slack workspace, right?**

Not search. Claude Tag can't search the workspace from a channel that includes guests, even under **Full access**. Removing the guests restores search.

The **How should Claude work in channels with guests** setting has two values that restore replies in guest channels. **Channel only** brings them back with channel-only access. **Full access** brings them back with the full access of the scope (the channel, workspace or **Slack** level where you set it), and only an organization Owner can choose it. Either value applies to every guest channel that scope covers.